**The 24 tools of Beautiful.ai MCP, compared by name**

Beautiful.ai MCP, the presentation connector for the Beautiful.ai plugin, shows 24 tools on its Claude marketplace listing. Each tool name begins with a verb, and sorting by that verb gives four groups.

| Group | Prefix | Count |
|---|---|---|
| Creation and export | `create_`, `export_` | 6 |
| Search | `find_` | 6 |
| Retrieval | `get_` | 7 |
| Listing | `list_` | 5 |

Creation and export is the only group with two prefixes. Five tools begin with `create_`: `create_presentation`, `create_slide`, `create_upload_url`, `create_public_link` and `create_password_protected_link`. One begins with `export_`, namely `export_presentation`.

Six search tools share the `find_` prefix. They are `find_image_asset`, `find_presentation_templates`, `find_presentations`, `find_shared_slides`, `find_team_slide_templates` and `find_workspace_users`.

Retrieval is the largest group, with seven members: `get_context`, `get_presentation`, `get_presentation_links`, `get_presentation_theme`, `get_slide`, `get_slide_examples` and `get_team_slide_template`.

The smallest group holds the five listing tools, which are `list_icons`, `list_shared_knowledge_notes`, `list_shared_themes`, `list_slide_templates` and `list_themes`.

Several nouns recur across the groups. The word "presentation" is in the names of creation, export, search and retrieval tools, as in `create_presentation`, `export_presentation`, `find_presentations` and `get_presentation`. Team slide templates have both a plural search tool, `find_team_slide_templates`, and a singular retrieval tool, `get_team_slide_template`. Themes appear in one retrieval name, `get_presentation_theme`, and in two listing names, `list_themes` and `list_shared_themes`. Links turn up in two creation names, `create_public_link` and `create_password_protected_link`, and in the retrieval name `get_presentation_links`.